**Q: I already have image uploads to Claude working on Amazon Bedrock. I assume I just put the PDF into the same "image" block and change the format?**

No, a PDF doesn't go in the image block. Sending a PDF to Claude on Amazon Bedrock is similar to sending an image, but the message content uses a `"document"` object in place of the `"image"` object. In Python, the content block looks like this:

```python
with open("./earth.pdf", "rb") as f:
    file_bytes = f.read()

{"document": {"format": "pdf", "name": "earth", "source": {"bytes": file_bytes}}}
```

The top-level key of the block is `"document"`. Inside it you set `"format"` to `"pdf"`, give the file a `"name"` (the filename without its extension), and put the file bytes under `"source"`. Place this block in the content list of a user message alongside a text block with your instruction.